**Messaging, `notify` and `log` on `ActionContext`**

`ActionContext` in the Claude Agent SDK email-agent demo (TypeScript) is the object given to action handlers, and it includes methods for communicating. `addUserMessage`, `addAssistantMessage` and `addSystemMessage` inject messages into the chat. `notify` sends a notification with an optional priority and type. `log` writes a message at an optional level. All of them return `void`.

```typescript
addUserMessage(content: string): void;
addAssistantMessage(content: string): void;
addSystemMessage(content: string): void;

notify(message: string, options?: {
  priority?: "low" | "normal" | "high";
  type?: "info" | "success" | "warning" | "error";
}): void;

log(message: string, level?: "info" | "warn" | "error"): void;
```